**Troubleshooting: a Claude Agent SDK agent forgets the conversation after a restart (Python)**

**Symptom.** A user sends "Lunch with Acme, $47", the process restarts, and the follow-up "What about $90?" arrives with no record of the first turn.

**Cause 1: the session existed only in memory.** Calling `.query()` repeatedly on one open `ClaudeSDKClient` keeps context without re-sending history, but that conversation ends with the process.

**Fix.** Switch to a disk-backed session. Each run reports an identifier on `ResultMessage.session_id`, and `receive_response()` guarantees that `ResultMessage` is the final event. After collecting the events into a list, the last element gives you the session ID in `.session_id` and the answer in `.result`. Store the ID, then supply it as `resume` in the next run's `ClaudeAgentOptions`. To leave the other settings unchanged, copy your existing options (`expense_options` below) with `dataclasses.replace`.

```python
from dataclasses import replace
from claude_agent_sdk import ClaudeSDKClient

# Turn 1: capture the ID and store it
async with ClaudeSDKClient(options=expense_options) as client:
    await client.query("Lunch with Acme, $47")
    turn1 = [m async for m in client.receive_response()]
session_id = turn1[-1].session_id

# Turn 2: new client, new process
resume_opts = replace(expense_options, resume=session_id)
async with ClaudeSDKClient(options=resume_opts) as client:
    await client.query("What about $90?")
    turn2 = [m async for m in client.receive_response()]
print(turn2[-1].result)
```

The second client picks up the earlier conversation from disk.

**Cause 2: the follow-up ran on a different machine.** `resume=session_id` relies on a transcript written to the local filesystem, and Anthropic's servers do not hold it. The session survives a restart on the same machine but does not carry over to another one.

**Fix.** Run the follow-up turn on the machine where the first turn ran.